The sprint-planning skill belongs to the product-management plugin in Anthropic's GitHub repository anthropics/knowledge-work-plugins, where it is defined in `product-management/skills/sprint-planning/SKILL.md`. Its job is to plan a sprint: it scopes the work, estimates the team's capacity, sets goals and drafts a sprint plan. The plugin that contains it is designed primarily for Cowork, Anthropic's agentic desktop application, and also works in Claude Code.